Budget about 4,590 extra input tokens on Claude Sonnet 5, or about 4,520 on any other supported model, for a request that gives Claude desktop control with all default member tools. That cost of roughly 4,500 tokens pays for the tool use system prompt and the definitions of the members. An application that disables zoom with `"configs": {"zoom": {"enabled": false}}` trims about 410 tokens from the total. These figures describe the computer use toolset `computer_toolset_20260801`.